Which field should identify a row in a verdict database? With Inference hooks, which only Claude Enterprise organizations can use, your AI security server answers each request from Anthropic with allow or deny, and you may want to save those answers. A good key is unique per delivery and unchanged when Anthropic retries a failed connection, so one delivery maps to one row. That describes the `webhook-id` header. Code that has already parsed the request body can use `request_id` instead, since the two values are equal.